Structuring a prompt with XML tags, using example-based learning and controlling output are prompt engineering principles that developers can study in Claude Academy. The same course shows how to design and assess prompts through testing workflows that are systematic and grading techniques that are automated. It concerns Claude models on Google Cloud's Agent Platform and is titled "Claude on Google Cloud".